**Q: I'm brand new to this. I ran the PDF cell in the Claude Cookbook's Skills intro notebook, and it's just been showing `[*]` for about a minute. Did I break something? Should I stop it?**

Let it keep running. The `[*]` marker is what a Jupyter cell shows while it is still executing. The "Introduction to Claude Skills" notebook (October 2025, default model `claude-sonnet-4-6`) says that generating a simple document with Anthropic's `pdf` skill, a beta feature called through `client.beta.messages.create()` in the Python SDK, typically takes 1-2 minutes. One minute of waiting is inside that range. The estimate is given for simple documents, such as the notebook's short receipt with three items and a total.